**Unreal Engine Skills: how a Claude Code plugin reaches into Unreal Editor**

Unreal Engine Skills is a plugin for Claude Code, listed in the plugin marketplace on claude.com. It connects Claude Code to Unreal Editor through the Model Context Protocol (MCP), so a developer can control the editor directly while staying in the terminal.

The editor's functions reach Claude Code as tools, and the tools are grouped into toolsets. According to its listing, the plugin exposes hundreds of tools across 30+ toolsets by way of Unreal's ToolsetRegistry. The areas they cover include actors, blueprints, materials, Niagara, Control Rigs, Sequencer, State Trees, widgets, the Gameplay Ability System and automation testing, and the listing says there are more.

To get from that catalogue to a single action, the plugin follows a three-step workflow called discover-and-dispatch. First it lists the toolsets that are available. Next it describes their schemas. Last, it invokes tools with validated arguments. The first two steps are the discovery and the third is the dispatch.

Tools are one half of the design, and context about the project is the other. The plugin includes a SessionStart hook that detects Unreal projects automatically, and engine source trees count among the things it recognises. The hook injects context whose purpose is to make Claude default to Unreal Engine conventions. The listing names three examples of these conventions: UObject patterns, Slate UI and UHT reflection.